**Q: When is the SDK's session tool runner *not* the right base for a user-facing Claude Managed Agents client with custom tools?**

The runner, available in Python, TypeScript and Go, executes custom tool calls for you, and for a client that real users depend on it's the choice when no call needs approval. Start from the Python or TypeScript reference custom tool loop instead in three cases:

- A tool uses approvals, meaning the `auto` or `always_ask` permission policy.
- Calls take longer than the 325 seconds that the runner gives each one (Go's `ToolTimeout` changes that limit).
- You're working in a language other than those three.

Separately, a session that starts workflow runs needs a loop that follows runs.